# Briefing: Telling Claude Code About Your Codebase and Your Tools

**The issue.** Anthropic's guide to CLAUDE.md files observes that users of AI coding agents restate architectural decisions, testing requirements and code style preferences whenever a conversation begins, and that the problem worsens as the codebase grows. CLAUDE.md, a configuration file holding project context for Claude Code, addresses this. Two of the guide's recommendations concern layout and tooling.

**Layout.** The guide advises giving Claude a map: a project summary plus a high-level directory structure. A simple tree output of key directories helps, as in its example:

```
main.py
├── logs
│   ├── application.log
├── modules
│   ├── cli.py
│   ├── logging_utils.py
│   ├── media_handler.py
│   ├── player.py
```

The map should also state the main dependencies, the architectural patterns and any non-standard organizational choices. Domain-driven design, microservices or specific frameworks should be documented where they are used. With this information Claude makes better decisions about where code lives and where changes belong.

**Custom tools.** Although Claude Code inherits the user's complete environment, it needs direction on which custom tools and scripts to use, such as a team's utilities for deployment, testing or code generation. The guide recommends recording each tool's name, basic usage and the occasions for invoking it, noting any `--help` flag, and adding common invocations for complex tools.

**MCP servers.** Claude Code is also a client for the Model Context Protocol (MCP), so it can connect to MCP servers that extend its capabilities. Project settings, global configuration and checked-in `.mcp.json` files are the ways to configure them. When tools do not show up as expected, the `--mcp-debug` flag helps track down the connection problem.